**Q: I just started as a shift supervisor, and our OEE sits around 65%. A colleague said that's ordinary and that 85% is the elite figure. Does Anthropic's Claude for Manufacturing plugin agree?**

Your colleague's numbers match it. The OEE reference in the plugin's daily-production-report skill says a plant reporting 60–70% is normal and 85% is world-class. OEE there means availability × performance × quality.

The reference raises those figures for a practical reason. It calls OEE the number everyone in operations knows by heart, and it says that familiarity is why a wrong OEE destroys trust in the whole report. In its words, "a supervisor who sees 91% on a bad week stops reading."